Running the tests for Anthropic's Go library usually takes a preparatory step, because most of them need a mock server that is set up against the OpenAPI spec. A contributor uses `./scripts/mock` for the server and `./scripts/test` for the tests themselves. The mock server project that the contributing guide of the Anthropic SDK for Go links to is steady, found at github.com/dgellow/steady.